**"How are they using Claude?" and "What are the results?"**

"How are they using Claude?" is a section of the Analytics Overview page for Claude Team and Enterprise plans. It shows adoption level, product stickiness, skills (cost per use and number of uses), connectors (number of users, plus counts of read and write actions) and "How agentic is their work?", which is in beta. A separate section, "What are the results?", reports PRs created, designs created, file operations, conversations, MCP writes and estimated time saved.